### Which features can't share a request with `fallbacks`?

*Building a shared request builder. Need the incompatibility list so I can add a guard.*

Three features conflict with the `fallbacks` field of server-side fallback, the Messages API beta in which the API retries a refused request on another model:

1. Batch processing.
2. A fallback credit token.
3. The client-side fallback middleware, which has the SDK do the retry.

A single request can't combine `fallbacks` with any of them. Your guard should reject `fallbacks` when the request is headed for a batch, when it carries a fallback credit token, or when the client has that middleware installed. The third case is a choice of where the retry lives: pick the server (`fallbacks` plus the `server-side-fallback-2026-07-01` beta) or the SDK, not both for one request.